**Q: When a policy says "we don't sell or share data with third parties" and a vendor gets data for its own purposes, the triage skill just labels that a "sale" automatically, right?**

No. The use-case-triage skill in the privacy-legal plugin of Anthropic's claude-for-legal repository lists that situation as a common privacy policy conflict, but it does not assign the legal label in advance. When an activity passes data to a vendor for the vendor's own purposes, the skill tells Claude to research whether the flow falls within a regulated "sale," "share," or other disclosure category. That research is to be done under each applicable regime, so the question is asked separately for every privacy regime that applies. As with all output from the plugin, the result is a draft for an attorney to review and verify.